# Worked Example: Three Moments in a privacy-legal Setup Session

A privacy lawyer runs the cold-start interview of the privacy-legal plugin, from Anthropic's claude-for-legal GitHub repository. Three points in the session show what the cold-start-interview skill instructs Claude to do.

**Choosing the reference PIA.** Asked for one privacy impact assessment (PIA), the lawyer has two candidates: an unusually polished one and a typical one that the lawyer is happy with. The typical one fits the request, since the skill asks for a representative PIA and says it need not be perfect. The purpose is for Claude to learn the team's structure and tone, how deep the team goes, and what it skips.

**Finding a delta in the DPA template.** Earlier in the interview, the lawyer said the team's position on breach notification is 72 hours. The team's standard data processing agreement (DPA) template says "without undue delay". The skill has Claude map every term in the template to the interview answers and bring up such differences, and this mismatch is the example it gives. The question to put to the lawyer is "which is the real position?"

**Having no output folder.** Near the end, the lawyer is asked where completed PIAs, DPA reviews and triage results are saved, and replies that they are not saved anywhere yet. The skill's scripted response begins "That's fine". The policy-monitor skill, which detects when practice has drifted ahead of the written policy, will still work in direct-query mode. The lawyer can ask it, "we want to start doing X, does our policy cover it?" Its crawl sweep, however, will have nothing to scan until the team begins saving outputs.